**Q: Two small Claude Code housekeeping questions. Can I look back at earlier `/btw` answers? And I've piled up plugins over the months, so how do I tell which ones I never touch?**

Both were covered by Claude Code 2.1.187 (June 23, 2026).

For the first, that release added arrow navigation to `/btw`. Press ← and → to step through earlier answers.

For the second, it improved `/plugin` to surface plugins that you haven't used recently, so you can clean them up. Open `/plugin` and look at what it flags. The feature brings those plugins to your attention so that you can decide which ones to get rid of. Both improvements need 2.1.187 or later, which `claude --version` will confirm.